Thirty days from receipt or generation is the period within which Anthropic deletes inputs and outputs on its backend, apart from the cases covered in its privacy article titled "How long do you store my organization's data?". This retention window applies to Claude for Outlook, the add-in for the Outlook inbox and calendar. An organization that has set up its own custom data retention settings should know that the add-in does not inherit them.